The name Claude calls and the name the proxy forwards to are different in the MCP tunnels quickstart, a Claude Platform research preview. From outside, the sample MCP server is the subdomain `echo` of the tunnel's domain. Inside Docker Compose, it is the service `hello-mcp`, where `hello_server.py` listens on port 9000. One entry in `config/mcp-proxy.yaml` joins the two, with the subdomain as key and the service URL as value:

```yaml
routes:
  echo: http://hello-mcp:9000
```